Samuel changed only a few lines of firmware code, yet the sign-off check on his pull request read **A classifier's definition cannot be used**. He searched his own diff for the mistake and found nothing related to classifiers.

His diff is the wrong place to look. Claude Approvals, the GitHub pull request check that reports who still has to approve, uses this title when the classifier definition needs fixing on the default branch. For a classifier named `repo/<name>`, the definition is the file `.claude/classifiers/<name>/def.yml`.

To learn what is wrong, Samuel opens a pull request that changes the definition, because such a pull request shows why the definition is refused. He corrects the file there and gets it merged into the default branch. The similar title **A classifier definition is not valid** calls for a fix in the pull request where it appears.